**Two ways to ask for the default permission mode (Claude Agent SDK, TypeScript)**

A developer who wants the default permission mode in a Claude Agent SDK session written in TypeScript has had two spellings to choose from since version 0.3.200. The original value is `'default'`. That release made SDK inputs also accept an alias for it, and the alias is `'manual'`. Code that relies on the alias needs version 0.3.200 or later of the TypeScript SDK.